Hana runs operations at a furniture company on a Claude Team plan. She has been keeping a spreadsheet of which company-wide brand styles exist in Claude, who made each one, and whether any has gone stale.

Claude already keeps that list for design systems. A design system captures colors, fonts, and components once so that Claude applies them to new decks and designs. On Team and Enterprise plans, every design system shared with everyone in the organization is listed in Organization settings > Artifacts, under Design systems, with its owner and when it was last updated.

The same list shapes what her colleagues see. When users start a new artifact, they see these shared design systems, and the organization default is preselected.